**Caveats in `recommendation_reasoning`**

`recommendation_reasoning`, a list of strings on the intake form of Anthropic's claude-for-manufacturing plugin, is where two caveats must be stated. When there is no capability profile, the recommendation is constraint-free and says so there. When there is no cost history, it scores on capability and dates alone and says that too. The intake form contract specifies that both caveats are prose on the recommendation, not flags.